# Runbook: adding a newly linked organization to a nightly plugin and connector sync

Use this procedure when a Claude Enterprise parent organization gains a linked organization and an existing sync job, authenticated with a Compliance Access Key, should include it.

**1. Confirm the basics.** The Compliance API must be on and the key must hold `read:compliance_org_data`. Plugins, plugin marketplaces and connectors sit in the Admin API (the Plugins API and the Connectors API), and this key can call their read endpoints directly.

**2. Establish how far the key reaches.**

- A key restricted to one organization reads that organization and no other, so it cannot take on the new one.
- A key covering the parent reads one organization per call. Without further instruction, that is the linked organization where the key was created.
- A key that has no organization of its own has to send `organization_id` on every plugin or connector read.

**3. Add a pass for the new organization.** Set the `organization_id` query parameter to its UUID or its `org_`-prefixed ID. No single read spans the whole tree.

**4. Recount the plugin calls.** Each pass may list and retrieve plugins, versions and marketplaces, download a version's files, and list installation settings and shares. These calls consume the Admin API's rate limits, and the Compliance API's limits do not cover them.

**5. Smoke-test the connector pass.**

```bash
curl --fail-with-body -sS \
  "https://api.anthropic.com/v1/organizations/connectors?organization_id=$NEW_ORG_ID" \
  -H "x-api-key: $ANTHROPIC_COMPLIANCE_ACCESS_KEY" \
  -H "anthropic-version: 2026-10-21" \
  -H "anthropic-beta: ce-connectors-2026-09-16"
```

On 404 Not Found, check the last header first, because Connectors API endpoints return 404 whenever it is missing. The Connectors API is in beta for Claude Enterprise organizations. Skip this step for an organization with HIPAA readiness enabled, since the API isn't available to it.